A data analyst at a city transit planning office has been told she may try the agent server that the infrastructure group maintains. Before messaging them, she wants a list of what to ask for.

When a self-hosted Claude Managed Agents server is run by somebody else, two things must come from that operator: the server's address, and how to authenticate against it. The operator may use single sign-on, in which case developers log in from a terminal, so the answer isn't necessarily a key to paste.

One task is hers alone: installing the latest version of the `ant` CLI. The CLI and the official SDK read the address from `ANTHROPIC_BASE_URL`, and an API key from `ANTHROPIC_API_KEY`. She should set these in a terminal kept for that server, without running Claude Code or `docker compose` there.